# Briefing for Content Teams: The Webflow Plugin for Claude

**Scope.** From a prompt, the Webflow plugin for Claude covers page design, CMS content, motion, traffic analysis and the launch of an entire site. Everything happens within the permissions already set in the team's Webflow workspace. Two of these areas concern editors and marketers most directly.

**Content at scale.** A CMS collection in Webflow is a database behind repeating content, with blog posts and case studies as typical examples. Through the plugin, Claude can set up such collections and restructure them. It can then write items and update them in bulk.

**Measurement.** A team member can ask about the site's traffic, its top pages and its engagement over time. The reply comes back in conversation.

**Tools.** The Webflow listing on the Claude marketplace shows 24 tools in total. Most names start with `data_`, and the exceptions are `ask_webflow_ai`, `asset_tool` and `designer_tool`. Among the prefixed entries are these eleven:

- `data_cms_tool`
- `data_analyze_tool`
- `data_localization_tool`
- `data_forms_tool`
- `data_comments_tool`
- `data_sitemap_tool`
- `data_sites_tool`
- `data_scripts_tool`
- `data_webhook_tool`
- `data_enterprise_tool`
- `data_agent_instructions_tool`

The last name echoes Agent Instructions, the directions that users write to tell agents how their site should be built.